While filling in a spreadsheet of which Anthropic features reach which deployment, an operations engineer at a podcast-transcript search startup gets to the row for requests sent to Claude Models on Google Cloud (Google managed). She has ticked the same boxes there as for her other deployments, assuming each feature follows the model wherever it runs.

One tick needs to be removed. Access Transparency does not cover requests to Claude Models on Google Cloud (Google managed), so that cell should read "not covered." The exclusion applies to Access Transparency specifically. Enterprise Frontier Safeguards (EFS), a separate feature that keeps encrypted copies of covered prompts and responses in Cloud Storage buckets in the customer's project, is available in beta on Google Cloud's Agent Platform. The spreadsheet should give the two features separate rows, because having EFS there does not bring Access Transparency coverage with it.